Two teams could let invalid thinking be discarded on Claude Fable 5.2 and see different increases in output tokens, if one rewrites past turns constantly and the other rarely does. The worst case is losing earlier thinking on every turn; when Anthropic tested that, the model thought again and spent more output tokens. Edit frequency determines the actual increase, so measure your own tasks before depending on `"drop_block"`, the beta value of `thinking.block_binding.prefix_mismatch_behavior` that requires the `thinking-binding-controls-2026-08-01` header.